**Our proxy for Vertex AI caches credentials by default. What token does the Claude Office add-in send it when `gcp_base_url` is set, and is caching okay?**

Don't store it. The gateway receives each user's Google OAuth access token, carrying the `cloud-platform` scope, as `Authorization: Bearer`. The gateway should forward that token to Vertex AI and keep no copy.

The add-in sends your gateway the same headers it would send to Vertex AI itself: `authorization`, `content-type`, `accept` and `user-agent`. Since these calls come from the browser, the gateway also has to meet the add-in's CORS requirements, and `authorization` must be listed by name in the preflight's `Access-Control-Allow-Headers` because a `*` wildcard doesn't cover it.